# Worked example: a quarterly business review for Claude Enterprise

Dana is the program owner for her company's Claude Enterprise deployment. The company designated her so that the rollout has internal ownership, and she also formed a lightweight Center of Excellence, a small group that curates prompts, Skills and playbooks. Skills are folders of instructions, scripts and resources that Claude loads dynamically for specialized tasks.

Leadership wants to know what the deployment has achieved. Because the rollout is now scaling, Dana builds her report around business value and treats activity counts as secondary.

**Adoption.** She takes active users, department penetration and feature usage from the Admin dashboards and API.

**Productivity.** For hours saved and tasks augmented she turns to the company's periodic user survey, which is the recommended way to measure those gains.

**Examples.** Numbers get paired with qualitative evidence, so she asks two team leads for short case studies. The marketing lead describes how the team shares a Project for campaign drafts, and an engineering lead describes work done with Claude Code.

**Retrospective.** A rollout phase has just closed, so Dana holds a brief look back with the Center of Excellence. They list the use cases that emerged, name the barriers that remain, and agree on what should change for the next phase.

**Cadence.** She schedules the next review for the following quarter. A regular reporting rhythm, such as quarterly business reviews, keeps stakeholders informed about Claude Enterprise.